One consultant, many projects: his terminal always has `ANTHROPIC_API_KEY` set for everyday experiments, while a menu-translation script for a restaurant group must call Claude with a different key. His workaround is a wrapper that overwrites the variable before each run and restores it afterward.

The wrapper isn't needed. A credential that code passes to the Claude SDK comes before the `ANTHROPIC_API_KEY` environment variable. If the script hands the restaurant project's key to the SDK client directly, the SDK uses that key whatever the variable holds.

The ranking continues below that point. When `ANTHROPIC_API_KEY` is set, the SDK and the `ant` CLI use it without looking for a CLI sign-in or Workload Identity Federation. `ANTHROPIC_AUTH_TOKEN` is another variable with a place in the full credential precedence order, so he should check for it too when working out which credential a script uses.